**Will engineers stop reading source code?**

Few engineers read assembly today, and some source code can follow that path until people no longer read it. The prediction is limited to some code and is hedged with the word "probably." It also carries a caveat that "there is no one size fits all," so the decision belongs to each organization and team, based on what it needs. Louis Claxton, Reshmi Krishna and Bernard Park take this position in "The path to an AI-native SDLC," which Anthropic published in December 2026.